**Which entries in a Bundle repository update need a connected GitHub organization?**

The requirement covers each entry that a current read doesn't show in the list where you're sending it. Such an entry must sit in a connected GitHub organization, and a single-repository entry must be one that the GitHub App reaches. A name left over from an older read falls in this group, and so does `acme/api` when the list currently holds `acme/*`. The Claude Tag API (beta, Claude Enterprise organizations only) calls this an added entry, and Update Bundle Repositories applies the rules to it.